**Q: Our payer has a COB/TPL file. With the anthropics/healthcare fraud-detection skill, Claude should add a `cob` table for it during loading, correct?**

It shouldn't. The skill's LOAD-CLAIMS.md guide tells Claude not to create a `cob` table. Known other coverage from the payer's COB/TPL (coordination of benefits / third-party liability) file is to be ingested as additional rows in the existing `enrollment` table, each carrying the other payer's `program` value. For a payer whose own spans say `medicaid`, a member's known Medicare coverage becomes another `enrollment` row with `program` set to `medicare`. Detector D21 looks for other coverage in `enrollment`, as a span for the same `bene_id` that overlaps the primary span and has a different `program`.